Residents ask a recycling-sorting assistant on the Claude API where things go, and a third of its eval failures involve glass. The town collects glass at drop-off points only, a fact that the prompt never mentions. The developer worries that a one-sentence patch is too small to deserve an eval run.

Eval hill-climbing (change the app, rerun a fixed eval, keep or revert) measures a change by its effect and ignores diff length. One missing fact can be the whole fix, and so can a new tool or a different `effort` setting. What matters is whether the cases showing the behavior lose enough score to clear the noise floor, the eval's chance variation. If the glass cases do, the single sentence earns its round as written, and the developer has no reason to pad it with extra wording.